**Q: My understanding is that Medallion's human experts are still involved and Claude Tag hasn't been left to answer payer questions by itself. True?**

That's correct. Anthropic's September 14, 2026 article says Claude Tag, the beta product that brings Claude into Slack as a teammate, does not answer payer-rules questions alone at Medallion. The company's in-house healthcare domain experts provide oversight and corrections. Every exchange also takes place in a Slack channel that anyone at the company can audit. Medallion, which automates provider credentialing, licensing, and payer enrollment, counts this expert review among the three things that CTO Armaan Sarkar said made it comfortable with the rollout, alongside workstreams free of protected health information and automated validation.